Oren, an accounts clerk at a wholesale florist, notices that a deposit made on the last day of the month is in the books but not on the bank statement. He is about to post a correcting entry and stops to ask whether he should.

He should not, according to the reconciliation skill in Anthropic's finance plugin (anthropics/knowledge-work-plugins). A deposit in transit, recorded in the general ledger (GL) and pending bank credit, falls under Category 1, Timing Differences. The category also covers outstanding checks (issued and recorded in the GL, pending bank clearance), in-transit transactions (posted in one system but pending interface to the other) and pending approvals (transactions awaiting approval to post in one system). These items arise from normal processing timing and should clear within the normal processing cycle, typically 1-5 business days. No adjusting entry is needed.